Active deals, deal activities, deal economics, deal ID, deal information and deal stage history are the six subjects named by a set of commercial leasing tools for Claude. In that order the tools are `dm_deals_get_active_deals`, `dm_deals_get_deal_activities`, `dm_deals_get_deal_economics`, `dm_deals_get_deal_id`, `dm_deals_get_deal_information` and `dm_deals_get_deal_stage_history`. All six are provided by the Yardi Deal Manager plugin in the Claude marketplace.